Leaving sent content untouched is what keeps reasoning valid on Claude Mythos 5.2, since preserved thinking on the Claude API binds each `thinking` block to every message before it. A harness that refreshes a progress note should therefore append the update as a new turn instead of overwriting the old note. A per-turn reminder that gets stripped afterward needs the same append-only treatment. Because one repair ends the breakage, both patterns are classed as Tier 2, Fixable.